Daniel leads a team of four web developers and would like ready-made extensions for Claude Code that everyone can install. Browsing the `skills/` directory of the GitHub repository anthropics/claude-code-playground, he notices it holds folders of skills shared by the Anthropic DevRel team, and he asks where the installable packages are kept.

The skills README of anthropics/claude-code-playground answers this: installable plugins live in the GitHub repository anthropics/claude-plugins-official, at https://github.com/anthropics/claude-plugins-official.

He did not find them in the playground because its `skills/` directory is for reusable skills that DevRel uses itself and that are not part of the official plugin marketplace. Those are shared as-is. The same README names a third location, anthropics/skills, for official example skills and the Agent Skills spec. For something to install as a plugin, Daniel goes to anthropics/claude-plugins-official.